A software company's support director has a dashboard of AI usage numbers, but it doesn't tell him why some agents grumble about the tools. He is about to extend the rollout and doesn't want to spread a flaw.

Anthropic's Enterprise AI Transformation Guide recommends feedback loops that capture qualitative insights alongside quantitative metrics. Step 3, "Scale impact," specifies surveying users quarterly on three points: what's working, what's frustrating, and what capabilities they wish existed.

The guide says these insights reveal two things. They show where to double down on successful patterns, and they show which approaches need course correction before they scale to enterprise-wide problems.

The director would keep the dashboard, add a quarterly survey with those three questions, and use the answers to decide what to expand and what to fix.